`type` and `skill_id` are the two values that identify an Agent Skill in a Claude Messages API request. An Agent Skill is a package of instructions, metadata and optional resources that Claude uses when it is relevant to the task. The developer supplies both values for every Skill and puts the entries in the `container.skills` list. The same request must include the code execution tool as well, since its container is where the Skills run.